# Troubleshooting: one Managed Agents agent has outgrown its limits

**Situation.** An operations agent in Claude Managed Agents has gained integrations for months. The next definition to be passed to `agents.create()` has 23 MCP server connections, 270 tool entries and 19 metadata pairs.

**Diagnosis.** Compare each collection with its cap.

- `mcp_servers` allows 20 connections, and every one needs a unique name. The draft is three over.
- `tools` allows 256 entries. This single array is shared by pre-built Claude Agent tools (`agent_toolset_20260401`), MCP tools (`mcp_toolset`) and custom client-side tools, so all three kinds draw on the same cap.
- `metadata` allows 16 pairs, with keys up to 64 characters and values up to 512.
- `skills` allows 500 entries, and the draft uses 12.

**Check placement first.** Connections to third-party capabilities such as GitHub or Asana belong in `mcp_servers`, while the matching `mcp_toolset` entries belong in `tools`. Confirm that no two servers share a name.

**Move guidance out of tools.** Several of the custom tools do nothing except return team conventions as text. The `skills` field exists for customized best-practices context and delivers it with progressive disclosure, and it has 488 free slots here.

**Split the work if the agent is still too large.** Create narrower agents, for example one for tickets and one for repositories, and let the original delegate through the optional `multiagent` field:

```
{type: "multiagent_20261001", subagents: {type: "enabled", predefined_agents: [...]}, workflows: {type: "enabled"}}
```

`predefined_agents` names the agents available for delegation. Note that dynamic workflows, controlled by `workflows`, stay on unless disabled, and the system prompt needs a line added for runs.